**Anthropic's test of quiet-agent reminders on Claude Opus 5.5**

The quiet-agent reminder, a turn-scoped system message that asks Claude for an update after several silent tool-calling steps, was measured in Anthropic's testing on Claude Opus 5.5. It roughly halved the share of coding tasks that had a long silent stretch. Cost didn't change measurably. A turn-scoped message is an instruction that lasts until the next user message, and the pattern uses two Claude API betas: `thinking-display-updates-2026-08-18` and `mid-conversation-system-clear-at-2026-08-21`.